Restream's plugin for Claude includes two analytics tools and two transcript tools for live stream events:

```
get_event_analytics_messages
get_event_analytics_viewers
get_event_transcript
list_event_transcriptions
```

The analytics pair is split by subject, with one named for messages and the other for viewers. The transcript pair has one tool that gets an event's transcript and one that lists an event's transcriptions. All four are named in the plugin's Claude marketplace listing.